Marcus runs a small events agency and wants to see his task board while he plans with Claude. Right now he switches between browser tabs, and a text summary of the board doesn't help him much.

Some Claude connectors, the links that let Claude reach outside apps and services, are interactive. An interactive connector can render a live interface directly within the conversation, such as a dashboard, a task board or a design tool. Not every connector has this ability. To find the ones that do, Marcus browses the Connectors Directory and looks for the Interactive badge. If the tool his agency uses carries that badge, connecting it lets the interface appear inside the chat where he is already working.